**Q: I only check `evaluated_permission` inside my branch for `agent.custom_tool_use`, since approvals are a custom-tool thing. Aren't they?**

They aren't limited to custom tools. In a Claude Managed Agents session with async tools, any tool-use event can arrive with `evaluated_permission` set to `ask`, and your client should allow or deny the call when that event shows up. A check that lives only in the custom tool branch skips the others, and since the session can stay `running`, no idle event may come to remind you.

The Python reply looks like this:

```python
reply = {"type": "user.tool_confirmation", "tool_use_id": call.id, "result": "deny"}  # or "allow"
client.beta.sessions.events.send(session.id, events=[reply])
```

Custom tools add one step: after allowing one, start it when the server echoes your confirmation.